**`budget` on `POST /v1/sessions`**

`budget` is an optional body parameter of Create Session in the beta Claude API. It sets an enforced spend ceiling for a Managed Agents session, with the amount given in cents, so "500" means $5. Omitting `budget` creates an uncapped session. Every model the session can run, meaning the agent's model and each callable agent's model, must have a public list price; otherwise the request is rejected with reason `model_not_budgetable`.